`sources.instructions`, in the `anthropic_beta_claude_tag_slack_workspace` resource of the Anthropic Terraform provider, is a read-only Attributes List. It names every settings level that contributes text to `instructions`, the instructions given to Claude. The broadest level comes first, and the order of the list is the order in which the levels' text is joined. When no level contributes any text, the list is empty.